A ferry-timetable assistant gains the ability to look up departures: the developer describes the lookup function to Claude by hand, then finds that even "hello" fails with HTTP 400. Suspecting the lookup code, the developer adds print statements, but the function is never reached.

The failure happens earlier. The hand-written description is a tool definition, and an invalid schema in a tool definition makes the Claude API reject the request as a parameter-validation error, 400 `invalid_request_error`. The user's message is irrelevant, since the bad definition travels with each request that includes the tool.

Because a 400 is not retryable, the fix is to read the error's `message` field, correct the schema and validate request structure before sending. On Claude Opus 5.6 and Claude Sonnet 5.6, a strict-tool schema with a keyword outside JSON Schema, such as `nullable`, is also a 400.